**Which file is read at which moment of the CAPA chain**

At either approval gate, the file to load is `../../shared/approval-gates.md`, and before any figure is stated it is `../../shared/computed-figures.md`. The rules for the Quality Register of open corrective actions (one row per nonconformance report, the banner, the fallback) are in `../../shared/live-dashboard.md`. For the Quality page and when the word "updated" is allowed, Claude reads `../../shared/command-center.md`. The handoff, along with what blocks the `root-cause-capa` skill, is in `../../shared/contracts/ncr.md`. This loading schedule belongs to `inspection-to-capa`, the corrective-action chain in Anthropic's Claude for Manufacturing plugin.